**Both web tools on my Claude Managed Agents agent share one list containing `example.com/blog`. Why is the request failing?**

The path is the problem, but only for one of the tools. A `web_fetch` domain must be a hostname without a path, so `example.com/blog` and `example.com/*` are rejected there with a 400 `invalid_request_error`. A `web_search` domain may carry a path suffix. Split the lists in your Python `configs`:

```python
[
    {"name": "web_search", "allowed_domains": ["example.com/blog"]},
    {"name": "web_fetch", "allowed_domains": ["example.com"]},
]
```

The search path cannot include spaces, `?`, `#`, `$`, `,`, `|`, `^` or `!`. A single trailing slash is ignored, so `example.com/` is treated as `example.com`. Plain hostnames remain preferable for `web_search`, because the search provider matches path suffixes as URL patterns, not strict host rules.